The Claude Code security-guidance plugin, which has Claude review its own changes for vulnerabilities, requires Python 3.7 or later on your `PATH`. Two cases raise that minimum to Python 3.10. The first is the agentic commit review, the deeper review that reads surrounding code when Claude commits or pushes. The second is running Claude Code through a third-party provider such as Amazon Bedrock or Google Cloud's Agent Platform, where all of the plugin's model-backed reviews need 3.10 or later.